**Onboarding conversation: who is allowed to change Claude's instructions in Slack?**

Priya joined the platform team at a Claude Enterprise company on Monday. Tomas maintains the team's Claude Tag setup, and he walked her through it.

**Priya:** I tried to reword Claude's instructions for a channel and the change was refused. Is my account missing a permission?

**Tomas:** No. We have Claude Tag read-only mode on. While it's on, claude.ai and Slack turn down a person's attempt to switch Claude on or off, or to edit other setting values such as the instructions and the model. The Claude Tag read-only mode rules list some exceptions.

**Priya:** Could I ask Dana to do it? She's an organization owner.

**Tomas:** She would get the same refusal. The restricted kinds of change are refused for every person, and being an owner doesn't exempt her.

**Priya:** Then where do the values come from?

**Tomas:** From the pipeline. That word means the scripts or Terraform configuration that call the Claude Tag API. Ours is Terraform. The mode is an organization setting that makes the pipeline the main source of Claude's settings, which is why we chose it: we wanted setting changes routed through the pipeline.

**Priya:** Dana showed me a setting called **API / Terraform read-only mode**. Doesn't that stop Terraform from writing?

**Tomas:** The name suggests it, but the limit falls on people. The API and Terraform are left alone, and each endpoint answers identically with the mode on or off.

**Priya:** Anything else before I open the repository?

**Tomas:** The Claude Tag API is in beta, with the beta header `experimental-claude-tag-2026-10-21`, and only Claude Enterprise organizations can use it.